**Q: I was browsing anthropics/claude-plugins-official on GitHub and found a folder called hook-development inside plugin-dev. What is it?**

A: It is a skill, at version 0.1.0, that belongs to plugin-dev, the Plugin Development Toolkit for building Claude Code plugins. The toolkit has seven specialized skills, and hook-development is the one that covers hooks: event-driven automation scripts that run in response to Claude Code events. The skill gives guidance for creating and implementing Claude Code plugin hooks, and its focus is the advanced prompt-based hooks API, in which an LLM makes the decision instead of a bash script. Its file is `plugins/plugin-dev/skills/hook-development/SKILL.md` in the anthropics/claude-plugins-official repository.